**I thought the only way to get a contract into Claude was to dig through the Drive file browser. My Drive is a mess, so is there a shortcut?**

Browsing isn't the only route. Clicking the (+) button in Claude's chat bar to look through files with the Google Drive integration is one option, and there are two alternatives. If the contract is a Google Doc, copy its link and paste it straight into your prompt. If you have the file on hand, drag it and drop it into the chat box area. Either method shares the contract with Claude for review, so you can skip hunting through folders and go straight to describing your business situation and the terms you're worried about.